**Worked example: two machines and a spindle motor**

This example applies the bad actor mode of the breakdown-diagnosis skill in Anthropic's Claude for Manufacturing plugin, which ranks a plant's assets both by total downtime minutes and by failure frequency. Machines A and B are illustrative and use the skill's own figures of one eight-hour outage and forty six-minute stoppages.

| Asset | Failures | Downtime minutes |
|---|---|---|
| Machine A | 1 | 480 |
| Machine B | 40 | 240 |

Sorted by minutes alone, Machine A leads and Machine B drops below it. This is the effect the skill warns about: one ranking conceals whichever problem it does not sort by, and the chronic problem is the one that gets concealed. Sorted by frequency, Machine B leads.

Machine A has high minutes and low frequency. The skill interprets that shape as one or two catastrophic failures, pointing at a major component, a rebuild, or a spare that should be on the shelf. Machine B has high frequency and low minutes, the shape of chronic small stoppages. The skill considers these usually more fixable, often a matter of a PM (preventive maintenance) interval, an adjustment, or a design issue that everyone has learned to live with. A machine near the top of both lists would be the genuine bad actor and the easy decision.

Counts still do not suggest a cause. The skill's own illustration is the row "spindle motor, 412 minutes, 6 events", which it calls a spreadsheet. Adding "four of six close-out notes mention coupling alignment" makes the row a recommendation. For that reason the skill treats the recurring theme from close-out notes as its differentiated column, filled in where the notes support a theme.